**Q: What `tool_choice` value does Anthropic's multi-tool example agent use? I can't spot it anywhere in the request.**

You can't find it because that Python loop doesn't pass one. Its requests contain just `model`, `max_tokens`, `tools` and `messages`. The work of handling several tool calls happens in the loop body, which builds one `tool_result` for each `tool_use` block (each tool request from Claude), collects them in a `tool_results` list, and submits the list as one user message. `run_tool` is the developer's own function for executing a tool.

```python
tool_results = []
for block in response.content:
    if block.type == "tool_use":
        result = run_tool(block.name, block.input)
        tool_results.append({
            "type": "tool_result",
            "tool_use_id": block.id,
            "content": json.dumps(result),
        })

messages.append({"role": "assistant", "content": response.content})
messages.append({"role": "user", "content": tool_results})

response = client.messages.create(
    model="claude-opus-5-6",
    max_tokens=1024,
    tools=tools,
    messages=messages,
)
```